An initial request has no credit token to send, while the retry after a refusal usually has one. In the Claude Python SDK, a single call can handle both cases by falling back to `anthropic.omit` when `token` is `None`:

```python
response = client.beta.messages.create(
    model=model,
    max_tokens=1024,
    cache_control={"type": "ephemeral"},
    messages=messages,
    fallback_credit_token=token or anthropic.omit,
    betas=["fallback-credit-2026-07-01"],
)
```

The call uses the beta messages method, places `cache_control` at the top level and lists the beta every time. This is the request shape for fallback credit, the Messages API beta that reduces the price of retrying a refused request on a different model.